**Choosing a Transcript Endpoint in the Claude Compliance API**

The Claude Compliance API has two endpoints that return a session transcript, and the kind of session decides which one applies.

*Did the session run as a Cowork session in an Anthropic-managed cloud environment?* Then it is a remote session. Call `GET /v1/compliance/apps/sessions/remote/{claude_remote_session_id}/messages`.

*Is it a local session?* Call `GET /v1/compliance/apps/sessions/local/{local_session_id}/messages`. Expect the messages oldest-first by default. To retrieve the local session itself rather than its transcript, drop the suffix and use `GET /v1/compliance/apps/sessions/local/{local_session_id}`.

*Looking for tool activity in a remote session?* The remote transcript has it: tool calls and tool results appear together with user prompts and assistant responses.

*Looking for thinking blocks or images from a remote session?* The remote transcript does not include either one.

*Found a `text` block with no content in a remote transcript?* Check for `added_as_context: true`. That flag on an empty block marks a note for the assistant that one of Claude's apps added to the user's message without displaying it to the user. Some notes of that kind are withheld in this way, while other added text is returned in full.

Note the different parameter names when building the URL: the local paths use `local_session_id`, and the remote path uses `claude_remote_session_id`.